A finance analyst's weekly script pulls numbers from Grafana, and this week one query produced no data. He can't tell where the values normally sit or where a failure would be reported.

Grafana's `POST /api/ds/query` answers with data frames, Grafana's format for query results. The grafana-api skill reference in Anthropic's claude-tag-plugins repository shows the shape, keyed by `refId`, the label he gave each query:

```
{"results": {"<refId>": {"frames": [{"schema": {...}, "data": {"values": [[...], [...]]}}]}}}
```

Each frame has a `schema` and a `data` object, and the values are in `data.values`. On error, `results.<refId>.error` and `results.<refId>.errorSource` are set and `frames` is empty. Since those fields sit under each `refId`, he changes the script to check `error` and `errorSource` for every query before reading `frames`.